Multiple eval trials per cost lever are a practice the Claude Cookbook guide "Cost Optimization on the Claude API" (August 9, 2026) stresses. A cost lever is a change such as caching, tool search or compaction that is meant to lower API spend. The guide ran each lever twice against an eval of 10 claims, recording pass count and cost per task, because a lever that seems promising in theory can have negative downstream effects in practice. Compaction, for instance, scored 10/10 in its first trial and 9/10 in its second.